Ad Library by Markifact, a plugin in the Claude marketplace, is made up of three listed parts. One is a connector named Markifact, which connects to api.markifact.com. The other two are skills, called ad-library and getting-started. The first skill handles searches of public ad libraries, and the second covers onboarding to the plugin's workflow.